Each time Fatima adds a field to her `Invoice` struct, she also edits a hand-written JSON schema that tells Claude what shape to return, and the two keep drifting apart. Anthropic's Rust SDK, the `anthropic` crate (public beta), can derive JSON schemas from Rust types once its `schemars` Cargo feature is enabled:

```sh
cargo add anthropic --features schemars
```

For structured outputs, which is her case, the feature brings the `parse` method on `Messages` and `JsonOutputFormat::for_type`. For tool definitions, it brings `Tool::for_type` and `Tool::strict_for_type`. `BetaTool` and the other beta types have the same methods, so code written against those types can derive its schemas as well. The feature is not on by default, so these methods are missing until she adds it.